More than 168,000 foundations and millions of grant records can be reached directly from Claude, according to one plugin listing on the Claude marketplace. The same listing says users can analyze giving patterns alongside searching the foundations and exploring the grant records. These figures and capabilities are claimed for Kindora Funder Discovery, a plugin for nonprofit funder research.